**Exit 14 and a JSON line that doesn't explain much**

*I'm launching my local server with `mcp-inspector --cli node build/index.js --method tools/list` and getting exit 14. I only keep the last line of output. Where's the real reason?*

It is above the line that you kept. In the MCP Inspector CLI, exit `14` with code `server_exited` means a stdio server, one that the CLI spawns from the command you give it, never came up. Either its command couldn't be spawned, or it exited before answering.

The server's own stderr is printed above the JSON error envelope, and that text is the diagnosis. If you pipe through `tail -1`, you discard it. Rerun without the filter, or save all of stderr, and read what the server printed.